`session.thread_created` is a webhook type for multiagent sessions in Claude Managed Agents. It has two triggers. The first is the coordinator opening a new subagent thread. The second is the session's advisor being consulted. A handler therefore cannot assume that every delivery of this type stands for a new subagent thread. Like other Managed Agents webhooks, it arrives as a signed POST to your HTTPS endpoint, with the name in `data.type`.